A filename and a content type can travel with the bytes when a Go program uploads to the Claude Files API. The upload params accept an `io.Reader` for the content, and the two labels are added for the multipart encoding by wrapping that reader. For a PDF, the labels might be `report.pdf` and `application/pdf`. The wrapper is `anthropic.File()`, and its result goes into the `File` field of `anthropic.FileUploadParams`.

```go
File: anthropic.File(report, "report.pdf", "application/pdf"),
```

These params are passed to `client.Files.Upload`, which needs Claude API Go SDK 1.65.0 or later and no beta header.